"Client-side" labels an Anthropic-provided tool on the Claude API whose design is already settled. Anthropic defines the tool's name, its schema and the usage pattern Claude follows, so the developer does not invent them. Anthropic also provides reference implementations. Execution remains with the developer: each call Claude emits must be carried out by the harness, the developer's code that receives tool calls and runs them.